**I'd much rather write Python than shell. What would a Claude Code status line with a little context meter look like?**

It takes only a few lines. Claude Code sends session JSON on stdin, and `json.load(sys.stdin)` reads and parses it in one step. The model name is at `data['model']['display_name']`. For context usage, the trailing `or 0` turns a null `used_percentage` into zero before `int()` converts it. String multiplication then builds a 10-character bar of filled and empty blocks:

```python
#!/usr/bin/env python3
import json, sys

data = json.load(sys.stdin)
model = data['model']['display_name']
pct = int(data.get('context_window', {}).get('used_percentage', 0) or 0)

filled = pct * 10 // 100
bar = '▓' * filled + '░' * (10 - filled)

print(f"[{model}] {bar} {pct}%")
```